In a website builder, Claude writes a whole page by calling a file-saving tool with the HTML as its argument. The designer wants to watch the markup appear in a preview pane, yet the argument reaches the app later than the developer would like.

Fine-grained tool streaming on Claude Platform fits this goal. It streams tool input JSON without server-side buffering, which lowers latency. Tool input is the JSON object of arguments that Claude writes for a tool call. In a Messages API stream, such input arrives in `content_block_delta` events of type `input_json_delta`, each holding a `partial_json` string.

The builder's delay concerns tool arguments rather than ordinary reply text, and removing the server-side buffering addresses that. One limit of streamed tool calls remains relevant: a `tool_use` block cannot be partially recovered if the stream is interrupted.